Programmatic tool calling changes where calls to your tools originate. Claude invokes them from code that runs in the code execution container, in place of making one model round trip for each call. A round trip here means going back to the model between one tool call and the next. The feature is part of Claude Platform and is relevant when a task involves many calls.